**Old tool output that an agent still needed**

An agent that ran a search many turns ago might depend on that result later. On Claude Sonnet 5.5, the model is warned ahead of any clearing of old tool results. Claude Sonnet 5.6 isn't told in advance, so a result can be removed before the agent has stored it. Developers migrating such an agent should confirm that it saves what it needs early enough. The feature responsible for the clearing is context editing, which is in beta.